After spotting one ignored rule in a data-pipeline migration agent's prompt, an engineer concludes that Claude disregards the whole process section and prepares to delete it. The agent runs on the Claude API.

One ignored rule says little about its neighbors, and mixed pictures should be expected. In one measured case, a forced-reasoning ritual counted zero everywhere, while a plan-file instruction was engaged in 17 of 20 runs.

The engineer should therefore tally each instruction separately: count the artifact it demands in existing transcripts, then subtract the marker's appearances in the prompt itself. Rules near zero are dead weight, nearly free while cached, and deleting them will not cut cost. Rules with high counts are driving real actions, so changing them should be tested on the migration eval. The 17-of-20 result is a single case and does not forecast this agent's counts.